# Troubleshooting threads in Claude Managed Agents multiagent sessions

These entries cover multiagent orchestration in Claude Managed Agents (beta). A subagent is an agent that the session's agent delegates a task to. A workflow run is the background execution of a program that the agent wrote to run many agents.

## The agent cannot send a follow-up message to an agent from a workflow run

This is expected. Threads that belong to a run do not accept follow-up messages from the agent, and the server archives each of them by the end of the run. You can still track the run through its phases and read every one of its threads.

If the task depends on a conversation after the first report, use subagent delegation. Each subagent has its own session thread, which you can list and stream, and that thread remains available until you archive it. The delegating agent decides each next step itself, so it can write to the same subagent again. Delegation is also the right fit when the agent needs specialists that you list, with system prompts and tools of their own.

## The session is at its thread limit although few subagents are working

A session can hold at most 25 child threads at a time, and idle threads are part of that count. Because a subagent's thread stays until you archive it, finished subagents can still occupy places. List the session's threads and archive those that need no further messages. Advisor threads and the threads of a workflow run are outside the limit, so they are not the cause.

## A subagent does not delegate to further subagents

Delegation goes one level deep. Plan the work so that the session's agent hands out all of the subagent tasks.